Which package manager a project uses determines what to type when adding an Anthropic SDK for Claude Managed Agents (beta). With `go get` the target is `github.com/anthropics/anthropic-sdk-go/v2`. With `npm install` it is `@anthropic-ai/sdk`, and with `dotnet add package` it is `Anthropic`, capitalized. `pip install`, `bundle add` and `cargo add` all take `anthropic`. PHP has an SDK as well, `anthropic-ai/sdk`, which makes eight languages once Java is counted. Gradle and Maven builds reference the Java SDK as `com.anthropic:anthropic-java:3.27.0`.

```kotlin
implementation("com.anthropic:anthropic-java:3.27.0")
```

```xml
<dependency>
    <groupId>com.anthropic</groupId>
    <artifactId>anthropic-java</artifactId>
    <version>3.27.0</version>
</dependency>
```